An engineer maintains several automated AI workers that hand tasks to one another, and when one misbehaves she spends her afternoon working out which step went wrong. She wonders whether software could take over some of that detective work. EvenUp, which builds an AI platform for personal injury law firms, did this internally. In Anthropic's customer case study, Emre Yamangil's team at EvenUp used Claude to build a set of agents whose job is debugging the company's other agents. Yamangil, EvenUp's Principal Machine Learning Engineer, named it as one of two internal projects his team built with Claude, the other being an AI cost-and-forecasting system. He said neither project would ever have been staffed on its own.